**Q: I'm new to this. I have a prompt for Claude and a pile of test inputs. What does "running an eval" actually involve?**

A basic prompt evaluation pipeline, as taught in the Claude Academy course "Claude with Amazon Bedrock", repeats four steps for every item in your dataset:

1. Take a test case from the dataset.
2. Merge it with your prompt template.
3. Send the merged prompt to Claude.
4. Grade the output with a grader, the component that assigns each response a score.

For example, a template with a question placeholder is filled with "What's 2+2?", Claude replies "2 + 2 = 4", and the grader scores that question and answer pair. The results from all test cases are then collected and organized for review.